**Q: I want a sidebar of past conversations in my agent app. I guess that means writing my own parser for the Claude Agent SDK's transcript files?**

No parser is needed. Recipe 05 of the Claude Agent SDK cookbook in anthropics/claude-cookbooks, "Building a Session Browser", builds that conversation-history sidebar by reading the SDK's on-disk session transcripts instead of writing a parser. It shows paginated session lists carrying branch, title and last-modified metadata, and it replays a stored session's messages without spawning the agent. You also learn to rename, tag and filter sessions, and to fork a session at any point and resume the fork as a live `query()` call. The notebook is `05_Building_a_session_browser.ipynb`, and the companion code is in `session_browser_demo/`.